The string `aws-external-anthropic` has two roles on Claude Platform on AWS, the Anthropic-operated offering reached through an AWS account. It is the service name for SigV4 request signing, and it is the namespace for the platform's IAM actions. Each platform action in an IAM policy is written as `aws-external-anthropic:<Action>`. The action that permits real-time inference is therefore spelled like this:

```json
"Action": ["aws-external-anthropic:CreateInference"]
```